An extended thinking budget on the Claude API must stay strictly below `max_tokens` whenever interleaved thinking isn't in effect; an equal value fails just as a larger one does. Either lowering `budget_tokens` or increasing `max_tokens` repairs the request. The failure is a 400 `invalid_request_error` whose message opens with these words:

```text
`max_tokens` must be greater than `thinking.budget_tokens`.
```